A digital tools manager supporting a clinical team is asked to get Claude ready for protocol work by Monday. The scientists have their files assembled, but he needs to know what else has to be in place.

Two additions are required for drafting a clinical trial protocol with Claude. The first is the sample Clinical Trial Protocol skill, which the team calls by name in its prompt: "Use the Clinical Trial Protocol skill to draft a Phase 2 protocol." The second is the Clinical Trials connector, which searches ClinicalTrials.gov.

The skill has prerequisites of its own: it needs code execution and web search, so he confirms that both are available to the team. He also reviews the skill's README section before anyone uses it. The PubMed connector, for searching published studies, is optional.